To tell the Claude API which organization member should get a new role, a caller puts that person's User ID into the URL, not into the request body. The ID is a string and forms the last segment of `/v1/organizations/users/{user_id}`. On the beta Update User endpoint, which is called with POST, this single path parameter is named `user_id`.